**`config.networking`: a union with two variants**

`config.networking` sets network access for an environment in Claude Managed Agents, a beta that uses the `managed-agents-2026-04-01` header. It is a union type, and its own `type` key selects the variant: `unrestricted` or `limited`. The SDK types define the union in full. Hosting is a different setting. The choice between `cloud` and `self_hosted` is made one level up, in `config.type`.

```json
{
  "name": "research-env",
  "config": {
    "type": "cloud",
    "networking": { "type": "unrestricted" }
  }
}
```